**I've built retrieval apps for years. Doesn't scoping a Claude assistant to a customer's internal wiki make it non-promptable by default?**

Scope alone doesn't do it. Claude Platform classifies an offering as promptable or non-promptable by what end customers can do. A domain or company-data assistant is promptable if end customers can ask in their own words and get Claude's answers as written, even when it covers a single field or only their company's documents.

It is non-promptable only if all three of these hold: it answers solely from sources that you, the developer, control; it checks each reply against those sources; and it declines everything else. An assistant that skips the check, or answers requests beyond those sources, doesn't meet the condition.